During a recorded demo of a ski-resort lift-scheduling agent, the presenter prints the shell's variables and a long value beginning `sk-ant-oat01-` appears on screen. The video is already public. A teammate suggests asking Anthropic to kill the value right away.

That value is `ANTHROPIC_ENVIRONMENT_KEY`, the credential that a Claude Managed Agents self-hosted worker uses to reach one environment's work queue. The worker is the process on your infrastructure that polls for work and executes the agent's tools. Anthropic cannot fast-revoke a leaked environment key, so waiting for help from that side leaves the exposure open.

Custody and rotation of the key belong to the operator. The resort's team should rotate it now and give the workers the replacement. Environment keys are generated in the Console with "Generate environment key" on the environment page. The new key belongs in a secrets manager, and any later exposure calls for another rotation.